**Q: Confused here. One of our Claude for Government organizations is way under its 7-day limit but its requests are being refused. We also set a 5-hour limit. Doesn't the bigger one win?**

Neither one overrides the other. In Claude for Government, the 5-hour cap and the 7-day cap are spend caps that apply at the same time, and an organization's usage is refused as soon as either is reached. The refusal lasts until that window resets.

Suppose the caps are $50 for 5 hours and $500 for 7 days. Spending $50 on self-managed seat tiers within the 5-hour window triggers refusals even though the 7-day total is far from $500. You can wait for the 5-hour window to reset, or a tenant administrator can raise or clear that cap.